Credentials for the Compliance API reach different endpoints according to their type and scopes:

| Target | Credential |
| --- | --- |
| Activity Feed (`GET /v1/compliance/activities`) | Any key with the `read:compliance_activities` scope |
| Safety Case endpoints | Some Compliance Access Keys and Console Admin API keys |
| Reading a flagged message | An access token instead of a key |
| All remaining endpoints | A Compliance Access Key carrying the relevant scope |

The Safety Case endpoints accept only some keys of those types, so holding such a key does not by itself guarantee access.